`tool_result` blocks in a user message keep the current agentic turn going under the Claude API's beta task budgets feature. The client is resolving tool calls that belong to that turn, so the existing token budget continues and no fresh one starts. This holds even when new content accompanies the results, as with the added text here:

```json
{
  "role": "user",
  "content": [
    { "type": "tool_result", "tool_use_id": "toolu_01", "content": "<npm audit output>" },
    { "type": "text", "text": "Also check the Dockerfile." }
  ]
}
```